Whether an AI suggestion suits a lawyer's own preferences can be measured by counting how often users accept what they are offered. "We think that's better than an eval, because it measures the subjective preferences of the user and whether we're meeting them," said Scott Stevenson of this approach in an Anthropic case study. Stevenson is CEO of Spellbook, the legal AI company that measures acceptance across every suggestion its contract product provides.